# Briefing for an Equity Research Desk: The `morning-note` Command

**What it is.** `morning-note` is a slash command in the equity-research vertical plugin of anthropics/financial-services, Anthropic's GitHub repository of reference agents, skills and data connectors for financial-services workflows. A vertical plugin is a bundle of skills, slash commands and data connectors for one line of business, and the README says these plugins can be installed on their own.

**Where it is defined.** The command lives at `plugins/vertical-plugins/equity-research/commands/morning-note.md`. Its metadata gives the description "Draft a morning meeting note" and leaves the argument hint empty, written as `argument-hint: ""`.

**What it asks Claude to do.** The command directs Claude to load the `morning-note` skill and then write a concise morning note that spans the coverage universe. Three topics belong in the draft:

1. Overnight developments
2. Earnings reactions
3. Trade ideas

**How the result should be handled.** According to the repository's README, nothing in anthropics/financial-services constitutes investment, legal, tax or accounting advice. The agents draft analyst work product such as models, memos, research notes and reconciliations, and a qualified professional is meant to review it. The README adds that they do not make investment recommendations or execute transactions, and that "every output is staged for human sign-off." The trade ideas in a `morning-note` draft fall under the same condition: they are material for a reviewer to check and are not recommendations.

**Who is responsible.** The README places responsibility on the user for verifying outputs and for compliance with the laws and regulations that apply to the user's firm.